The would-be prefix is the part of a Claude API workload's input that is shared across requests and byte-stable from one to the next. It is the only input counted when sizing what prompt caching could save. The ceiling comes from re-billing the spend on that prefix at the cache-read rate of the model in use. That rate is a fraction of the base input price, and the fraction differs by model, so it is looked up on Anthropic's Pricing page for the specific model.